**Q: A script Claude ran in Excel failed. Which trace fields explain why, and is `blob_not_found` a Microsoft error?**

Open the `agent.tool_execution` span that the Claude for M365 add-in sent to your custom OpenTelemetry collector. `tool.success` is a boolean, and on failure `tool.error_type` classifies the error.

`tool.office_error_code` holds the error code from Microsoft's Office.js API. It is set mainly on failed calls of `execute_office_js`, the tool that runs a script Claude wrote. Examples are `PropertyNotLoaded` and `InvalidArgument`. A code the add-in does not recognize is recorded as `other`, and the attribute is absent when the error has no such code, such as a JavaScript error in the script.

`blob_not_found` is the add-in's own code, used for a script that tried to attach an image but had none.